**I called Get Bundle in the Claude Tag API and the response shows none of the repos or plugins I set up. Did they get lost?**

Their absence from that response is expected. In the beta Claude Tag API, Get Bundle returns one Bundle but leaves out what the Bundle grants:

```
GET /v1/organizations/claude_tag/bundles/{bundle_id}
```

Each kind of grant has its own read endpoint under the same path. Get Bundle Plugins (`/plugins`) returns the Bundle's Plugins, Get Bundle Repositories (`/repositories`) returns its repositories, List Bundle Credentials (`/credentials`) returns its credentials without any secret, and List Bundle Domains (`/domains`) returns its domains. Seeing those four kinds of grant takes those four calls in addition to Get Bundle.